An engineering lead at a booking service cannot tell which parts of his product are actually tested. He wants to know which user scenarios have checks, which API endpoints are exercised, and whether the tests match what customers really do. The Claude marketplace listing for TestChimp MCP says that it gives Claude a full QA workflow for a repository, and that it does so by connecting to the user's TestChimp project and reading coverage signals from it. Three of those signals are named: scenario coverage, API contract coverage, and TrueCoverage, which is drawn from real user behaviour. His three questions line up with those three signals, so connecting TestChimp MCP to his TestChimp project lets Claude read the data he was looking for.